**Enabling compaction in Managed Agents**

*I've used the `compact_20260112` edit on the Messages API for a while. Now I'm porting to Claude Managed Agents. What do I enable there, and how would I notice that history got compacted?*

There is nothing to enable. In Managed Agents, compaction (beta) is always on, and it compacts the session's conversation history so that it fits the context window. The opt-in step you know, adding an edit to `context_management.edits`, belongs to the Messages API.

To see when it happens, watch for the `agent.thread_context_compacted` event. Every compaction emits one, so you can log those events or count them to learn how often a long-running session has had its history compacted.